Who grants access to Anthropic's beta Zero Data Retention offering depends on where Claude runs. A customer of Claude Models on Google Cloud (Google managed) goes through its Anthropic account team, while a customer on Amazon Bedrock goes through AWS. The Claude Console route starts at the Programs page. An organization that doesn't see the offering listed there submits an application, and an Organization Admin accepts the terms from that page once Anthropic has confirmed eligibility. Setup then follows the platform's guide. The entry to look for is **Enterprise Frontier Safeguards** (EFS).